A developer streams a structured Claude response in PHP, collects it with `MessageAccumulator`, and finds `null` where a `Person` object was expected. That is normal for the Anthropic PHP SDK: an accumulated message has a `null` `parsedOutput()`. The data is in the message's text block (`$block` below). Decoding that text with `json_decode(..., true)` and handing the array to the `StructuredOutputModel` class produces the object through `Person::fromArray`.

```php
$data = json_decode($block->text, true);
$person = Person::fromArray($data);
```